If you look for your CLAUDE.md text or your output style's instructions in the Claude Code system prompt, you won't find them there. The system prompt precedes the conversation, whereas these two kinds of content are placed within the conversation. Claude Code inserts them as context messages of its own, and the name for such a message is a system reminder.